# How to summarize changes to synced Claude Code memory and settings

Two activity types in the Compliance API feed track a user's synced Claude Code stores on Anthropic servers. `claude_code_user_memory_updated` is recorded when synced private memory is updated or deleted, and `claude_code_user_settings_updated` is recorded when synced settings are updated or deleted.

**1. Request the two types.** The `activity_types[]` filter cannot be combined with `exclude_activity_types[]`.

```http
GET /v1/compliance/activities?activity_types[]=claude_code_user_memory_updated&activity_types[]=claude_code_user_settings_updated
```

A page can hold fewer than `limit` activities while `has_more` is `true`, so continue paging until `has_more` is `false`.

**2. Describe each activity.** This Python function takes one parsed item from the response's `data` array:

```python
def summarize(activity):
    if activity.get("type") == "claude_code_user_memory_updated":
        unit, whole = "memory file paths", "synced memory for this scope"
    else:
        unit, whole = "settings entries", "synced settings store"

    if activity["deleted_all"]:
        return f"entire {whole} deleted in one request"

    written = activity.get("keys_written_count")
    deleted = activity.get("keys_deleted_count")
    return f"{unit}: created or updated={written}, removed={deleted}"
```

The unit differs by type. On a memory activity, `keys_written_count` is the number of memory file paths created or updated and `keys_deleted_count` is the number of paths removed. On a settings activity, the same two fields count settings entries. Both counters are optional and may be null.

The reach of `deleted_all` differs as well. For memory it covers the user's entire synced memory for the scope in question, and for settings it covers the entire synced settings store. In both cases the deletion happened in one request.

**3. Keep the checksums.** Both types carry `previous_checksum` and `new_checksum`, the checksums of the synced memory or settings before and after the change. When the store did not exist before the change, `previous_checksum` is null.